An individual user who wants Claude to work with their Benchling experiments and notebooks authenticates with their own Benchling account. The process starts under Settings > Connectors in Claude, where the user clicks "Connect" and follows the instructions. That connects the Benchling integration, provided the Benchling tenant has Benchling AI (Deep Research) and remote MCP enabled and the customer has V3 API access with the AI Agents endpoint.